**When a leftover API key overrides a Claude Code login**

A forgotten `ANTHROPIC_API_KEY` environment variable can override an account login in Claude Code, even for someone who has access. Clearing it takes three actions: unsetting the variable, deleting it from the shell profile, and restarting. Running `/status` afterward shows which auth is active. The symptom that points to this cause is a 400 error reading "organization disabled" that appears immediately after login.